Wen, an engineer maintaining an agency's permitting system, opens the model list in Claude Desktop and sees the same Claude model twice. She is about to start a large task in Code and isn't sure which line to click.

The duplicate comes from her app version. On Claude for Government, releases of Claude Desktop earlier than 2.31226.0 show two entries for any model that offers the 1M context window, meaning about one million tokens (short pieces of text) of conversation kept in view at once.

To be certain she gets the larger window, Wen checks the selection when she begins new work. In Code, the right entry is marked **1M**. Elsewhere in the app, it is labeled **1M context window**.